Priya has just opened her first pull request against Anthropic's Terraform provider, the public beta plugin that manages an Anthropic organization and Claude Managed Agents resources as code. Among the automated jobs listed under her pull request is one named `breaking-changes`, and she wants to know where its logic lives so she can read it.

The job runs the code in `tools/tfcompat/` in the anthropics/terraform-provider-anthropic repository. That directory holds tfcompat, the project's breaking-change check, and the `breaking-changes` CI job runs it on every pull request. Priya's change did nothing special to trigger it, since each pull request gets the same check. To see what the job is doing to her branch, she can open `tools/tfcompat/` in her checkout of the repository.